Sam, an Owner of his nonprofit's Claude organization, has agreed with the web team to cap monthly spending on the donations-site repository, and now he has to find where to type the number.

Repository limits for Claude Code Review and PR Steward are set in the repository's **Edit** dialog:

1. Open **Organization settings > Claude Ship** (claude.ai/admin-settings/claude-ship#code-review) and click **Edit** beside the repository.
2. In the **Monthly spend limit** row, click **Add limit** or **Change**.
3. Enter an amount in the **Code review** field or the **Steward** field. The two limits are separate, and he can set either or both.
4. Click **Save**.

The amount is in US dollars at list price, before discounts, and spend resets on the first of each month (UTC). The organization's other limits keep applying.